`@claude review` starts Claude Code's Code Review only for a commenter with write, maintain, or admin permission on the repository. For a pull request from a fork, the permission on the base repository is the one that counts. Unless the pull request is yours, Claude can answer a comment that lacks this access with: "No review was started: manual reviews can only be requested by someone with write access to this repository." Ask someone who has write access to comment instead.